A wedding photographer named Devon keeps a tight schedule and dislikes finding appointments he never agreed to. He wants help finding times to phone new inquiries, but he worries that an assistant with access to his schedule will start filling it.

The lead-triage skill in Anthropic's Small Business plugin separates proposing from booking. Its rule is that Claude never creates calendar events until the user has approved them.

The skill first has Claude ask, "Propose call slots for any of these?" If Devon agrees, Claude checks Calendar for open 30-minute windows in the next two business days, avoids slots within 15 minutes of existing events, and proposes two options per lead. Those options are suggestions, and no event is created until Devon explicitly approves it. This fits the plugin's general promise that every skill pauses before taking action.